**`OTEL_LOG_USER_PROMPTS` and `OTEL_LOG_ASSISTANT_RESPONSES` in Claude Code**

`OTEL_LOG_USER_PROMPTS=1` makes Claude Code include user prompt content in its OpenTelemetry output; it is disabled by default. `OTEL_LOG_ASSISTANT_RESPONSES` governs assistant response text on `assistant_response` events: `1` logs it and `0` keeps it redacted. Left unset, the response variable takes the value of `OTEL_LOG_USER_PROMPTS`, so enabling prompt logging also enables response logging unless it is set to `0`.

```bash
export OTEL_LOG_USER_PROMPTS=1
export OTEL_LOG_ASSISTANT_RESPONSES=0
```